Fetching or removing a single summary of a Zoom meeting or webinar involves OAuth scopes under the `meeting` product, even when the summary belongs to a webinar. For retrieval, the Zoom plugin's granular scopes reference (in anthropics/knowledge-work-plugins) names `meeting:read:summary`, and for removal it names `meeting:delete:summary`; both also come in `:admin` and `:master` versions. Zoom's names for these two endpoints are "Get a meeting or webinar summary" and "Delete a meeting or webinar summary".